Elena, an internal tools developer at a consultancy, built a mod for Claude Desktop that calls the bundled GitHub connector itself to write to a repository. The call was refused, so she switched to Auto mode, hoping that the safety classifier would let it through. It was refused again.

Claude Desktop on third-party (3P) deployments refuses a mod's own calls to built-in write tools, and Auto mode doesn't change that. The exception is a tool that `toolPolicy` allows. `toolPolicy` is the per-tool setting on the built-in server's `managedMcpServers` entry, so Elena needs her administrator to allow the tool there. A wildcard such as `outlook_*` covers no write tool that asks by default, and irreversible GitHub actions such as merging a pull request need `"allow"` under the tool's exact name.